An engineer at a video game studio is sketching an internal dashboard for the studio's Claude Console organization. Before drawing any screens, he wants to know which things code can control and whether one credential covers all of them.

Claude Platform's Admin API, the programmatic interface for managing an organization, covers five groups of resources:

* Organization members and their roles
* Organization invites
* Workspaces and their members
* API keys
* Service accounts, federation issuers, and federation rules

The last group carries a condition. Service accounts, federation issuers, and federation rules can be managed only with an access token that has the `org:admin` scope. If his dashboard authenticates with a Console Admin API key instead, those screens won't work. He should also plan for the invite button: by default, sensitive actions in a Claude Console organization, such as inviting a member, also require an `org:admin` access token.